**`usage.iterations` as the basis for conversation totals**

`usage.iterations` is the field to sum when measuring the tokens that a Claude API conversation consumed under on-demand compaction (beta, header `compact-2026-09-04`). A request with the `compaction` parameter gets back a summary block in place of a reply, and since no reply is generated, the response's top-level `input_tokens` and `output_tokens` both read zero. The summarization call is still billed. Totals built from the top-level fields leave it out, while totals built across the iterations include it.